**What `refresh_connection()` returns and raises**

`refresh_connection()`, from Anthropic's Python sample for Linked billing on Claude Platform (OAuth is in beta), gives its caller one of these results:

- On success it returns `(access_token, expires_at)`, with the expiry in Unix seconds.
- `RefreshOnHoldError` says the customer's refresh token must never be resent.
- `httpx2.HTTPStatusError` reports a refusal that leaves the refresh token usable.
- `httpx2.ConnectError` or `httpx2.ConnectTimeout` is re-raised when the first request never connected.

Catching `RefreshOnHoldError` in order to try again is unsafe, since another send of that token can end the customer's link.

```python
def refresh_connection(connection_id: str, *, force: bool = False) -> tuple[str, int]:
```